Half the problems flagged by an online store's theme scanner turn out to be false alarms, and the developer is tired of opening each template to check. Anthropic's orchestration mode example (Claude API, Python, model `claude-opus-5-6`) sends every result to a verifier subagent whose job is to knock it down. The verifier must rebuild the claims with its bash tool instead of trusting them, and doubt counts as refuted.

```python
def verify_prompt_for(subtask: str, result: str) -> str:
    return (
        "Adversarially verify the subagent result below: try to REFUTE it. Re-derive the "
        "claims yourself with bash rather than trusting the result, and look for evidence "
        "that contradicts them. Default to refuted if uncertain. Call report_findings with "
        "summary 'refuted: <why>' or 'confirmed: <why>', citing the file:line or command "
        "output that decided it.\n\n"
        f"""Subtask: {subtask}

Result to verify:
{result}"""
    )
```

`report_findings` is the tool that subagents call to finish, so each verdict names its deciding file line or command output. The example's bash tool runs commands locally with no sandbox.